Tax-loss harvesting candidates, in the TRES Finance plugin for Claude Code, are the five lots with the largest unrealized losses. Claude is told to list them next to the five lots with the largest unrealized gains and the oldest lots by Purchase Date. The same checklist counts all lots, totals cost basis, unrealized gains and impairment, and splits the lots by Cost Basis Method, such as FIFO (first in, first out) or LIFO (last in, first out). The tres-report-analyzer skill's playbook sets these steps for the Cost Basis Stack Per Wallet report, identified as `COST_BASIS_STACK_PER_ACCOUNT`.